**Q: To show costs at 85% of list in Claude Desktop on 3P, do I enter 85 as the multiplier?**

Enter `0.85`. The key `inferenceModelPricingMultiplier` ("Price multiplier", since version 1.37937.0) in Claude Desktop on 3P (third-party) takes a number between 0 and 1, so 85 is out of range. It scales every estimated cost on the Usage page, and 0.85 means 85% of the price.

```json
{
  "inferenceModelPricingEnabled": true,
  "inferenceModelPricingMultiplier": 0.85
}
```

The first key in that example matters: `inferenceModelPricingEnabled` turns on the cost estimate, and the multiplier is ignored while it is off. A `modelPricing` in Claude Code's managed settings takes priority over both keys.